An indie developer wants a "fix my script" button inside a desktop app for hobbyist programmers and needs the smallest working starting point in TypeScript. Claude Managed Agents handles this in two calls: one defines the agent (model, instructions, tools), and the other opens a session, a running instance of that agent inside an environment.

```ts
const agent = await client.beta.agents.create({
  name: "Coding Assistant",
  model: "claude-opus-5-6",
  system: "You are a helpful coding agent.",
  tools: [{ type: "agent_toolset_20260401" }],
});

const session = await client.beta.sessions.create({
  agent: agent.id,
  environment_id: environmentId,
  async_tools: { type: "enabled" },
  title: "Hello World Session",
});
```

Here `environmentId` identifies an existing environment, the template for the container in which tools execute. Passing `agent.id` as a string selects the agent's latest version. The `async_tools` setting can only be chosen at creation, and it changes how the client answers tool calls.